**Q: How do I pass command-line flags to Claude in the Claude Code Base Action?**

Use the `claude_args` input. The Claude Code Base Action (`anthropics/claude-code-base-action@beta`) is the GitHub Action that runs Claude Code in a workflow, and it passes whatever you put in `claude_args` directly to the Claude CLI as additional arguments. The input is optional and defaults to an empty string. A single flag fits on one line, as in `claude_args: '--allowedTools "Bash(git:*),Read,Glob,Grep"'`. Several flags can be written as a multi-line YAML value:

```yaml
- name: Run Claude Code with limited turns
  uses: anthropics/claude-code-base-action@beta
  with:
    prompt: "Your prompt here"
    claude_args: |
      --allowedTools "Bash(git:*),Read,Glob,Grep"
      --max-turns 5
    anthropic_api_key: ${{ secrets.ANTHROPIC_API_KEY }}
```